Half an answer can appear on a user's screen and then turn out to be text that the app has to throw away. This happens on Claude Platform when a safety classifier, checking the response as it streams, stops it over a possible policy violation. The outcome is called a streaming refusal. Part of the text has sometimes been shown by that point, so a stream handler must recognize the refusal and get rid of what it displayed.